**Q: I never picked a permission mode, and after an update my Claude Code terminal session opened in auto mode. VS Code did the same. Did I break something?**

Nothing is broken. Claude Code 2.1.284 (September 28, 2026) changed interactive terminal sessions and VS Code sessions to start in auto mode whenever no permission mode is configured. The change applied on every plan and every provider, so neither your subscription nor your API provider exempts you from it. The condition that matters is "no permission mode configured": the `permissions.defaultMode` setting still overrides the new starting behavior. If you want your Claude Code sessions to begin in a different permission mode, set `permissions.defaultMode` to that mode and it takes precedence over auto mode.